**How Anthropic decides employee access to its systems**

Access to Anthropic's systems is not handed to employees broadly; it is kept to what is needed. Anthropic counts this among its organizational security measures for consumer products, where it helps protect data from Claude Free, Pro and Max accounts and from Claude Code when used with those accounts. The standard name for the approach, and the one Anthropic uses, is the least privilege principle.